**Pausing a headless run until someone answers**

Lena is building an internal tool that wraps Claude Code with the Agent SDK and runs it without a terminal session. Before certain tool calls, her tool must gather an answer from a colleague in its own interface and then pick up where things stopped. Cancelling the call is not what she wants.

The `"defer"` decision covers this. A `PreToolUse` hook, a script that Claude Code runs before a tool call executes, exits 0 and prints:

```json
{"hookSpecificOutput": {"hookEventName": "PreToolUse", "permissionDecision": "defer"}}
```

Returning `"defer"` ends the turn with the tool call preserved, so an Agent SDK wrapper can collect input and resume. It is the fourth `permissionDecision` value, alongside `"allow"`, `"deny"` and `"ask"`, and it is available in non-interactive mode, meaning Claude Code started with the `-p` flag.